`thinking: {"type": "disabled"}` is not accepted by Claude Opus 5.6 (`claude-opus-5-6`). A Messages API request that carries this setting fails with a 400 error, because thinking on this model can't be turned off. The message names the replacement: the adaptive thinking type, together with a low effort level in `output_config.effort`, the setting that governs how much the model thinks.

```text
"thinking.type.disabled" is not supported for this model. Use "thinking.type.adaptive" and to minimize thinking, set "output_config.effort" to "low".
```